A request for personal data reached a travel company's help desk yesterday. The coordinator hasn't found any records yet and isn't sure what she could usefully say this soon.

The dsar-response skill in Anthropic's privacy-legal plugin (claude-for-legal repository) has Claude draft an acknowledgment letter, Step 5a, for this stage of a Data Subject Access Request (DSAR). Its target is same-day to 3–5 days after receipt, always well inside the regime's statutory window. The letter confirms receipt, states what the controller understands the request to be, gives the response clock and target date, and asks for any identity-verification material still outstanding. It does not contain the substantive disclosure. The skill calls a prompt acknowledgment the first regulator-visible signal that the DSAR process is working, and says it reduces the risk of a duplicate request or an early complaint. An attorney approves the draft before it is sent.